Claude Tag is the Claude product that Mid-Ohio Food Collective's engineers brief in Slack to work through the codebase of FreshTrak, the food bank's pantry software, and open pull requests. Anthropic's case study of the Food Collective reports that a technical support team member who was not an engineer was set up on Claude Tag and talked through her first task by phone. Her pull request was waiting in Slack by the time Mark Mollenkopf, Director of Software Engineering, got home, and it went to production the next day. Mollenkopf's comment was, "She's not an engineer. She is now."